Yuki covers a company that most of her clients have never studied. Before any valuation argument, her report has to show what the business is, who runs it, what it sells and to whom.

The initiating-coverage skill in Anthropic's financial-services repository handles this with the "Company 101" section of its Task 4 chart list, which has seven required charts. History is covered by chart_05 Company Overview/Timeline and chart_06 Key Milestones Timeline. Next come chart_07 Organizational Structure, chart_08 Product Portfolio Overview and chart_09 Customer Segmentation. The group closes with chart_15 Market Size Evolution (TAM) and chart_16 Competitive Positioning Matrix. All seven depend on the Task 1 company research, which has to document history, management, products, customers, market sizing and the competitive landscape first.